# Review notes on a setup plan for a Claude Enterprise project

A team lead on a Claude Enterprise plan drafted this plan for a shared classic project:

1. Use the required project tag as a private notes field.
2. Give analysts "Can view" and ask them to keep the project instructions current.
3. Archive the project at quarter end so that departing members lose access.

**Item 1: change it.** Project tags serve to track spend by cost code, and when the organization requires them, each required tag needs a value as the project is created. They are not private. Tag names and values can be seen by all users in the organization, so sensitive information must stay out of them.

**Item 2: the role is too narrow.** Project instructions tell Claude how to behave and respond across all chats in the project; they are entered through "Set project instructions" and stored with "Save instructions." A "Can view" member can read the instructions, knowledge and contents and can chat in the project, yet has no editing rights. Maintaining instructions calls for "Can edit," a role that also covers modifying knowledge, updating member settings, adding project tags on Enterprise plans and actively contributing. Assign it with that breadth in mind.

**Item 3: this will not revoke anything.** Archiving leaves sharing permissions untouched and removes no one. Members, permission levels and project knowledge are all preserved, and they come back exactly as they were when the project is unarchived. Replace this step with removing each departing member in the project's sharing settings.